Claude Science users who connected lab machines or clusters to the standalone app will need to set those connections up again after moving into Claude. Anthropic gave this instruction on December 15, 2026, alongside its guidance for moving existing projects, chats, files, and project memory from the standalone app into Claude on web and desktop.